**Q: I'm not one of those people who tests once and walks away. I ran my Claude prompt several times, found two edge cases and patched the wording for both. Surely that covers me?**

It beats a single test, but it does not cover you. Trying a prompt a few times and adjusting it for a corner case or two handles the cases you happened to think of. Users will often still do very unexpected things that never crossed your mind, and your patches were not written for those.

The stronger option is an evaluation pipeline: automated testing that scores the prompt so you can iterate on objective data. It costs more effort upfront and gives much more confidence than a handful of manual runs.